**Missing shared libraries as a cause of Claude Code startup failures**

When Claude Code on Linux prints its version but crashes or hangs on startup, absent shared libraries are one thing to rule out. The remedy may be installing system packages. On a musl-based distribution such as Alpine Linux, also check for a mismatch between musl and glibc binaries, which is its own issue. With `claude` on your PATH, list the missing libraries using `ldd`:

```bash
ldd "$(command -v claude)" | grep "not found"
```